Before setting up Anthropic's `ai-governance-legal` plugin, a team can gather its key vendor AI agreements, an impact assessment it completed earlier, and its AI or acceptable use policy, which may be handed over as either a file or a URL. A model inventory or an allowlist/blocklist is also requested where one exists. These are the seed documents for the plugin's `cold-start-interview` skill, whose instruction to Claude about them is "Read all provided."